**I'd like to create an Anthropic workspace from Terraform. What does the simplest definition look like, and how do I apply it?**

The Anthropic Terraform provider defines a workspace with the `anthropic_workspace` resource, which takes a `name` argument. Its README gives this example, a workspace called research:

```hcl
resource "anthropic_workspace" "research" {
  name = "research"
}
```

In the README's getting-started configuration, this resource follows a `required_providers` entry with `source = "anthropics/anthropic"` and a `provider "anthropic"` block that sets `organization_id`. To apply it, set up a credential first, then run the two commands in order:

```sh
terraform init
terraform apply
```